**Q: What permission modes exist in the Claude Agent SDK for TypeScript?**

Six, defined by the `PermissionMode` type, which controls tool execution:

```typescript
type PermissionMode =
 | "default"
 | "acceptEdits"
 | "bypassPermissions"
 | "plan"
 | "dontAsk"
 | "auto";
```

- `"default"` gives standard permission behavior.
- `"acceptEdits"` accepts file edits automatically.
- `"bypassPermissions"` bypasses most permission checks, though some controls still apply in this mode.
- `"plan"` is planning mode, in which Claude explores and plans.
- `"dontAsk"` denies any call that would otherwise prompt.
- `"auto"` has a model classifier review actions such as shell commands and network requests.

Note that `"dontAsk"` does not mean "approve without asking". It avoids the prompt by denying the call.